An engineering manager is planning next quarter's work and must tell his director exactly which versions the team's SAPUI5 app will be on after an upgrade. If the team uses UI5 Modernization, a plugin on the claude.com marketplace for modernizing SAPUI5 and OpenUI5 applications, its listing gives him two numbers. The plugin's structured five-phase workflow upgrades a UI5 app to manifest version 2.0.0, with a minimum framework version of 1.136.0.

He can write both into the plan: 2.0.0 is the manifest version, and 1.136.0 is the minimum for the framework. The upgrade runs through `/modernize-ui5-app`, which launches all five phases. Each phase commits separately, and a final report documents any issues that require manual attention, which gives him a list of the leftover work to schedule.